**Advice column: "I only run the staff organization. What can I do while I wait?"**

*Our company offers Enterprise Frontier Safeguards (EFS, the beta feature on Claude Platform) to customers, and they already have it. I'm an admin of just our internal organization, where employees use Claude. Can I get things moving from my side?*

Your useful move is a request. Your organization has to be linked to the one that carries customer traffic, regardless of what customers already have, and linking requires an admin of that organization and of every organization linked to it. Ask a colleague who administers both.

In the meantime, leave three things undone with your unlinked organization. Don't open the Verification Portal (https://portal.anthropic.com) with it, don't accept terms, and don't request zero data retention (ZDR) for it. Any of them can block the link you're waiting for.

Give your colleague two points to consider. First, the link can't be reversed, whether an existing organization like yours is linked or a new one is created. Once it's made, changes in the portal are limited to a person who is an admin of all the linked organizations. Second, linking can rule out some Cyber Verification Program access levels, so if your company plans to apply for one, the Anthropic account team should be asked beforehand.

Your colleague works in the portal with the customer-traffic organization selected and follows the setup steps on the **Enterprise Frontier Safeguards** card under **Programs**. After the link is in place, your own admin role is enough to set up EFS in the Claude Console.